**The `apify-actor-development` skill**

`apify-actor-development` is a skill in the Apify plugin for Claude. Its job is to develop, debug and deploy Apify Actors, which are serverless cloud programs for web scraping, automation and data processing. The plugin's listing names three occasions for using it: creating new Actors, modifying existing ones and troubleshooting them.